The asset-comps synthesis phase in the `anthropics/life-sciences` repository ends with Claude being told to update `waypoints/progress.json`, keeping the notes already in `iteration_notes`:

```json
{
  "complete": true,
  "output_file": "competitive_map.md",
  "current_phase": "synthesis",
  "iteration_notes": "[the notes so far, with this phase's added]"
}
```

Claude is then to send the user the report path and a one-paragraph headline. If the user asked for the map itself as the reply, the file's text is sent word for word instead. Should the user request changes, `complete` is set back to false until they are written.